**code.claude.com/docs**

code.claude.com/docs is where the Claude Code documentation lives, with details on `/init`, @-references, permission modes, skills, MCP and hooks. It is also the place to verify version-specific details. Claude Code ships frequently, so anything that depends on a particular version should be checked there before it is distributed internally.